**I'm new to Claude Code and a tip beside the spinner mentioned `/focus`. What does that do?**

`/focus` is a Claude Code command that gives a pared-down view with just three things in it: your prompt, a one-line summary of the work, and the response. You type it as a slash command:

```
/focus
```

The message you noticed is a spinner tip, and the one that suggests `/focus` was added in Claude Code 2.1.269. The 2.1.269 release note lists the tip as the addition and describes the command as the way to get that three-part view.